Accenture validated its Claude Opus-powered approach internally first, on its own global IT infrastructure. In Anthropic's May 21, 2026 article, Accenture reported taking security testing coverage from roughly 10% to over 80% across 1,600 applications and 500,000+ APIs, and cutting scan turnaround from 3–5 days to under an hour. These results underpin what Accenture's Cyber.AI platform delivers to clients.